A freelance developer wants Claude Code to stay inside one project folder. She attached a script to the moment the working directory changes and had it return a blocking answer, but nothing was blocked.

Her hook, a handler Claude Code runs automatically, sits on `CwdChanged`, which has no decision control. The same holds for `Setup`, `Notification`, `SessionEnd`, `PostCompact`, `InstructionsLoaded`, `StopFailure`, `Interrupt`, `DirectoryAdded` and `FileChanged`. These ten events exist for side effects such as logging or cleanup.

They are still useful to her: a `CwdChanged` hook can log each move, and a `SessionEnd` hook can delete temporary files. To refuse an action, she has to choose an event that supports decisions, such as `PreToolUse`, which can return `permissionDecision: "deny"` for a tool call.